`GET /rest/api/3/filter/search` searches saved filters in Jira Cloud. A single filter, including its `jql` query (JQL is the syntax used for Jira issue search), is read with `GET /rest/api/3/filter/{id}`. A new one is created with `POST /rest/api/3/filter`, whose body has `name`, `jql`, `description` and `favourite`. The jira-api skill in Anthropic's claude-tag-plugins repository lists these beside `GET /rest/api/3/dashboard`, which returns dashboards and takes a `filter` parameter of `my` or `favourite`.

```
POST /rest/api/3/filter
{"name","jql","description","favourite"}
```